Anthropic's Message Batches API, which processes groups of queries to Claude asynchronously, is offered at a 50% discount compared with standard API calls. The reduction covers input tokens and output tokens alike. In its October 8, 2024 announcement, Anthropic explained that the discount lets developers take advantage of infrastructure cost savings.